If a research project's original goal turns out to be unreachable, the project faces an existential threat. One response is to aim for another goal of equal value, replacing the thought "I failed to do X" with "The world needs Y instead, which I CAN do." Anthropic's Bio-Research plugin names this response Comparable Goal Substitution and lists it as the second strategy in Skill 7, Problem Inversion Strategies, of its scientific-problem-selection skill.